Generic replies are what an AI tends to produce when it lacks context about a scientist's work. The remedy is to tell it about one's research, methods and goals, and to set things up so that this knowledge carries over from one session to the next. Claude Academy covers how to do that in the beta course AI Fluency for Scientists, under the heading "Give AI the context and goals it needs."